`"defer_loading": true` on a Model Context Protocol (MCP) tool means that the tool's description is not sent to the model initially. The option is a boolean, defaults to `false`, and is set inside an `mcp_toolset` in the Claude Messages API's beta MCP connector:

```json
{
  "type": "mcp_toolset",
  "mcp_server_name": "example-mcp",
  "configs": {
    "specific_tool_name": {"defer_loading": true}
  }
}
```

It is used together with the tool search tool, which searches across large tool sets.